# Choosing a stop key in Claude Code

Claude Code's interactive mode has several keys that halt or move work aside, and each one reaches a different target.

**You want to redirect Claude mid-turn.** Press `Esc`. The current response or tool call stops, Claude keeps the work done so far, and any messages you have queued are sent next. Check the screen first, because `Esc` acts on other things when they are present. It closes an open dialog. It deselects a selected footer item, such as a row in the subagent panel below the prompt. On a permission prompt it declines the action, just as **No** without a comment would.

**You want to interrupt a running operation.** `Ctrl+C` does that. When nothing is running, the first press clears the prompt input and a second press exits Claude Code.

**The work should continue out of your way.** `Ctrl+B` moves running Bash commands and agents to the background, and tmux users press it twice. To see running shells and subagents afterward, run `/tasks`. `Ctrl+T` is a different view: it shows or hides Claude's to-do checklist in the status area.

**Every background subagent should stop.** Press `Ctrl+X Ctrl+K` twice within 3 seconds to confirm. Besides stopping all running background subagents in the session, it turns off artifact auto-replies for the rest of that session. The shortcut works even while a background subagent's permission prompt is open.

**You want to leave.** Press `Ctrl+D` once to see a confirmation hint, then again within 800ms to exit. With text in the prompt, `Ctrl+D` deletes the character after the cursor and does not exit.

Shortcuts may vary by platform and terminal.